**Financial Modeling Suite: expected generation time**

The Financial Modeling Suite test in the Claude Cookbook notebook "Building custom Skills for Claude" (October 15, 2025) prints a timing notice before it sends its request: generating a complex financial model may take 1-2 minutes. The request in question combines that custom skill with Anthropic's pre-built `xlsx` skill and the code execution tool to build a full discounted cash flow (DCF) workbook in Excel. The notebook runs on `claude-sonnet-5-5` unless the `ANTHROPIC_MODEL` environment variable names another model.